`zoom-mcp/whiteboard` is a skill in the partner-built Zoom plugin for Claude, found in the GitHub repository anthropics/knowledge-work-plugins. It gives Claude guidance for the plugin's bundled Zoom Whiteboard MCP (Model Context Protocol) connector: how to authenticate, which endpoints to use, how whiteboard IDs map, and how to run tool workflows such as `list_whiteboards` and `get_a_whiteboard`. The skill's description says to prefer it when a request is specifically about Whiteboard MCP rather than general Zoom MCP. Its front matter includes these lines:

```yaml
name: zoom-mcp/whiteboard
user-invocable: false
```